A client has ended its contract with a small architecture-rendering studio, and Lena wants to switch off that client's Claude project area from code. She'd like to switch it back on if the client returns next year.

The Admin API can archive a workspace, which is what Claude Platform calls such an area, but there's no way back. Archiving can't be undone. Within seconds, every Developer API key created for that workspace is archived, and keys scoped to the organization can no longer act in it. Historical data is kept for reporting. A returning client would need a new workspace.

In the Python SDK, with an Admin API key in `ANTHROPIC_API_KEY`, the ID is passed positionally:

```python
import anthropic

client = anthropic.Anthropic()

workspace = client.organization.workspaces.archive("wrkspc_01JwQvzr7rXLA5AGx3HKfFUJ")
print(f"archived_at: {workspace.archived_at}")
```

The returned workspace carries its `archived_at` value. The default workspace can't be archived.